**Q: What does the longer setup of the legal-clinic plugin add, and how long does it take?**

Plan on about 15 minutes. The full path of the cold-start-interview skill, which configures the legal-clinic plugin in Anthropic's claude-for-legal repository, builds on the basics of the 2-minute quick path (practice areas, jurisdiction, supervision model) and adds six things. It records the ethical preconditions and sets the supervision flag triggers. It creates document templates for each practice area from the clinic's own filings. Handbook content is captured to feed `/ramp`, the command students run to onboard, and local court rules are captured to feed `/draft`. The semester dates are recorded as well.